Why list old events at all when rejoining a Claude Managed Agents session from Go? The purpose is deduplication: the client needs a record of past event IDs to compare live events against. It fills a `map[string]struct{}` with one key per event and checks the iterator for an error before moving on to the live tail.

```go
history := client.Beta.Sessions.Events.ListAutoPaging(ctx, session.ID, anthropic.BetaSessionEventListParams{})
seen := map[string]struct{}{}
for history.Next() {
    seen[history.Current().ID] = struct{}{}
}
if err := history.Err(); err != nil {
    panic(err)
}
```

The SDK method supplying that history is `ListAutoPaging`.